**The firewall is fixed, so what does the user do now?**

A network team tells Devon, a support lead at a publishing house, that an editor's laptop can now download from `downloads.claude.ai`. The editor still has the old error on screen in Claude Desktop on third-party (3P).

Devon should have her restart Claude Desktop and then retry each download that failed. For the virtual machine workspace bundle, she starts or opens a task, or clicks **Retry** on **Couldn't download Claude's workspace**. For the Claude CLI binary, the agent helper that runs sessions, she starts a new conversation or task.

If the messages persist, the next step is a diagnostic report, which includes the errors the app logged for these downloads. On the laptop, go to **Help → Troubleshooting → Generate Diagnostic Report**, click **Export to file**, review the files in the saved `.zip`, and send it to the company's Anthropic representative.